**Q: I want Claude Code to ignore our monorepo's top-level CLAUDE.md and another team's rules folder, but only for me. My teammates shouldn't be affected. What do I write, and where?**

Use the `claudeMdExcludes` setting, which skips instruction files by path or glob pattern, and put it in `.claude/settings.local.json` so the exclusion stays local to your machine:

```json
{
  "claudeMdExcludes": [
    "**/monorepo/CLAUDE.md",
    "/home/user/monorepo/other-team/.claude/rules/**"
  ]
}
```

The first pattern drops the top-level CLAUDE.md, and the second drops the rules directory from the parent folder. Adjust both to your own layout, remembering that Claude Code matches them against absolute file paths. If your organization deploys a managed CLAUDE.md, this setting can't exclude it.